The compiler rules in the Claude Code Migration Kit ban the compiler inside the translation loop, and the kit gives two reasons. What it calls the cheap reason is load: an expensive build run independently by 64 agents "turns the machine into a space heater." The important reason is Step 3's contract, "drafts don't need to compile." The kit holds that an agent that can compile will start optimizing for the compiler instead of the rulebook that governs the translation, playing it safe and translating less.